**The Compliance API in the Enterprise Admin Console**

The Compliance API can be turned on to record administrator activity when an organization manages Claude Desktop on 3P (Claude Desktop on a third-party provider) with the Enterprise Admin Console. Its reach is wider than the organization where it's enabled: recording starts in every organization under the same parent organization. Admins should check what it captures before switching it on.